The reference custom tool loop for Claude Managed Agents (TypeScript SDK, beta `client.beta.sessions` namespace) is the client loop that answers calls to tools your own code runs. It keeps the state of each call from the session's own events. Because the events are what it works from, the client can reconnect after a stream drops, or restart its process, and still know where every tool call stands.